**`connectAgent()` in the Zoom Cobrowse agent portal example**

`connectAgent()` is the function that runs on page load in the agent portal example of the partner-built Zoom plugin's Cobrowse get-started guide. It POSTs JSON with `role: 2`, a `userId` and a `userName` to the developer's token service, reads the agent's JSON Web Token, and sets the portal iframe's source. The token service URL is a placeholder.

```javascript
async function connectAgent() {
  const response = await fetch("https://YOUR_TOKEN_SERVICE_BASE_URL", {
    method: "POST",
    headers: { "Content-Type": "application/json" },
    body: JSON.stringify({
      role: 2,
      userId: "agent_" + Date.now(),
      userName: "Support Agent"
    })
  });
  const { token } = await response.json();
  // set the iframe src with token
}
```